`axt-verify run` has a limit worth planning for: it re-reads only the last 7 days of Access Transparency events, so older history on the Activity Feed is not re-checked against the transparency log (beta). Keep the events you export. If you want to know whether an older event was removed from the feed or rewritten there, export that date range again and compare it with the copies you kept. The re-export can also be verified with `axt-verify events FILE`.